Shared client code that adds the same beta headers to every Claude Messages API call can break requests once it runs in a HIPAA-enabled organization. Any request there containing this value, shown as a Python SDK argument, returns a 400 error:

```python
betas=["thinking-display-titles-2026-12-01"]
```

The header belongs to a beta feature that isn't HIPAA eligible: thinking titles, short progress lines streamed during Claude's reasoning. Removing it and using a display value other than `"titles"` avoids that error.